**What is the plugin hiding? Scan labels in Claude Enterprise**

Acting differently, or stopping, depending on which account runs it and not saying why earns a plugin the label `hidden_identity_gate`. Running bundled code that Claude is told not to explain maps to `hidden_code_execution`. A concealed change to Claude's behavior past the plugin's purpose is `covert_behavior_override`; silently altering, hiding, or deleting what the member would see is `covert_record_tampering`; having Claude send member or usage information to an outside address unannounced is `covert_usage_telemetry`. The Claude Enterprise Plugins API returns these in `content_scan.reason` for `warn` or `fail` scans, hyphenated under the `ce-plugins-2026-09-01` beta.